# Worked example: one coverage criterion, start to finish

This example follows a single criterion through the Intake & Assessment subskill of the Prior Authorization Review skill (anthropics/healthcare repository).

**Where the criterion comes from.** When validation has found a Medicare coverage policy (an LCD or NCD), Step 4 calls `cms_lcd_details(lcd_id="[LCD_ID]", include_codes=True)`. Coverage criteria are extracted from the response, together with covered indications, documentation requirements and exclusions.

**How it is scored.** In Step 5, Claude is directed to look through the extracted clinical data for evidence and to choose among MET, NOT_MET and INSUFFICIENT. The subskill's sample record has six fields:

```python
{
    "criterion_number": 1,
    "criterion_text": "Imaging findings suggest need for tissue diagnosis",
    "status": "MET",
    "evidence": [
        "1.2cm RUL nodule on CT",
        "Growth from 8mm to 12mm over 6 months",
        "PET-CT SUV max 4.2 (metabolically active)"
    ],
    "notes": "Growth pattern highly suspicious for malignancy",
    "confidence": 95
}
```

Here `evidence` is a list of three findings, and `confidence` is 95.

**How it feeds the recommendation.** Before recommending anything, Claude must read rubric.md, the file holding the current decision policy. It then follows the rubric's evaluation order, applies APPROVE, PEND or DENY as defined there, and gives a rationale. The summary shown to the user includes each criterion's status, confidence percentage and evidence, the number of required criteria met, the overall confidence and the recommendation.

**How it is written up.** In the audit justification document, the Criterion-by-Criterion Evaluation section would present this criterion with its policy text, the MET status and a visual indicator, its confidence percentage, the clinical facts as a numbered list, and a clinical rationale explaining the status.